**Picking a model with refusal retries in mind**

For an application that wants credit on retries after refusals, model choice comes down to four families. Mythos offers `claude-mythos-5-1` and `claude-mythos-5-2`. Fable offers `claude-fable-5`, `claude-fable-5-1` and `claude-fable-5-2`. Opus has `claude-opus-5`, `claude-opus-5-5` and `claude-opus-5-6`, while Sonnet has `claude-sonnet-5-5` and `claude-sonnet-5-6`. Those ten make up the supported list for fallback credit, which is in beta on Claude Platform under the header `fallback-credit-2026-07-01`.